An on-call engineer gets a complaint that an agent returned the wrong spreadsheet overnight. He needs to find out which tool it called, what it decided along the way and where things went wrong.

If the agent runs on Claude Managed Agents, the place to look is the Claude Console. Anthropic built three aids directly into the Console for Managed Agents: session tracing, integration analytics and troubleshooting guidance. According to Anthropic, these let developers inspect every tool call, decision and failure mode. The engineer can use the tracing for the overnight session to go through the tool calls and decisions that led to the bad spreadsheet, and turn to the troubleshooting guidance in the same Console.